ai-visibility-executive-report prepares an evidence-linked briefing, according to the Claude marketplace listing for AI Visibility - Automations.app, the plugin that includes it. The briefing separates four things: presence, citation, factual accuracy and next actions. Reporting across AI assistants is one of the areas that the listing on claude.com names for the plugin's 14 evidence-based skills.